Rafael asks Claude Code to help write two pieces of Claude API code: a streaming app with custom tools, and a Managed Agents job that has to produce a finished report. Reviewing the result, he finds two identifiers he did not ask for and wonders where they came from.

Both match guidance in the `claude-api` skill bundled with Claude Code. Version 2.1.271, released on September 14, 2026, updated that skill in two ways. It enables `eager_input_streaming` on streaming custom tools, which fits his streaming app. It also starts deliverable-shaped Managed Agents work, meaning work aimed at a concrete deliverable such as his report, with `user.define_outcome`.

Rafael can keep both as the skill's intended pattern. Since the skill ships with Claude Code, `claude --version` shows whether he has the release containing this update.